Readers of a fund accountant's draft slide keep mistaking the total line for another data row, and the top row barely stands out. The table guidelines of the pitch-deck skill in the Pitch Agent plugin, found in Anthropic's anthropics/financial-services repository, describe how to set those rows apart. The header row gets bold text, a shaded background in the template's brand color and a contrasting text color for readability. The summary or total row gets bold text, a heavier top border that acts as a separator line, and distinct background shading. Light shading on alternate rows is optional, and the guidelines note that it improves readability. She styles the header and total rows this way, then decides whether the rows between them need alternating shading.